`tracking_status: 'webhook_only'` marks a meeting record that the meeting dashboard example of the Zoom plugin for Claude (`anthropics/knowledge-work-plugins`) created from a webhook event. The handler takes the meeting ID as `String(payload.object.id)` and looks it up in the `meetings` Map. When the meeting wasn't pre-fetched through the Zoom REST API, the handler builds a minimal record with the ID, the topic, and empty `participants` and `events` arrays.

```javascript
const meetingId = String(payload.object.id);

let meeting = meetings.get(meetingId);
if (!meeting) {
  meeting = {
    id: meetingId,
    topic: payload.object.topic,
    participants: [],
    events: [],
    tracking_status: 'webhook_only'
  };
  meetings.set(meetingId, meeting);
}
```